A solutions architect is writing the risks paragraph of a proposal that would move a client's Zoom reporting onto Zoom's single-endpoint query interface. He needs an honest list of drawbacks. The Zoom plugin's GraphQL reference names four limitations of the Zoom GraphQL API while it is in beta.

The first is coverage: not all REST endpoints are available through GraphQL. The second is stability, as features may change during the beta. Third, access is not automatic and requires an explicit beta signup, at https://beta.zoom.us/key/GRAPHQL. Finally, the documentation is less comprehensive than what exists for the REST API. Coverage bears directly on his proposal, because the same reference marks GraphQL query support for Reports as only partial.